The developer of a recipe-planning app has typed every agent event as `any`, and a misspelled field reached production. The Anthropic TypeScript SDK (`@anthropic-ai/sdk`) ships types for Claude Managed Agents events, all under the beta namespace `Anthropic.Beta.Sessions`.

Tool calls come in three kinds: custom tools that the app runs, the agent's own tools, and MCP server tools. One union covers them:

```typescript
type ToolCall =
  | Anthropic.Beta.Sessions.BetaManagedAgentsAgentCustomToolUseEvent
  | Anthropic.Beta.Sessions.BetaManagedAgentsAgentToolUseEvent
  | Anthropic.Beta.Sessions.BetaManagedAgentsAgentMCPToolUseEvent;

type Outgoing = Anthropic.Beta.Sessions.BetaManagedAgentsEventParams;
type Incoming = Anthropic.Beta.Sessions.BetaManagedAgentsStreamSessionEvents;
```

`BetaManagedAgentsEventParams` describes an event that the app sends to a session, such as a tool result. `BetaManagedAgentsStreamSessionEvents` describes an event that arrives on the session's stream. A handler typed with it can switch on `event.type` and read the fields of each case.